**common-errors.md in the Zoom plugin**

`common-errors.md` is a troubleshooting file in the `rest-api` skill of the Zoom plugin, a partner-built Claude plugin in Anthropic's GitHub repository `anthropics/knowledge-work-plugins`. Its path is `partner-built/zoom-plugin/skills/rest-api/troubleshooting/common-errors.md`. Titled "Common Errors - HTTP Status Codes and Zoom Error Codes", it describes itself as a "Complete reference for Zoom REST API error codes, HTTP status codes, and solutions." It tabulates 2XX, 4XX and 5XX statuses, lists Zoom's numeric error codes, and works through detailed failure scenarios.